The assignment mechanism is the classification that the integration-management skill in Anthropic's claude-for-legal corporate-legal plugin gives each acquired contract. It takes one of five values:

- `consent-required`: an explicit clause prohibits assignment without counterparty consent (Tier 1 or 2).
- `coc-provision`: a change of control clause gives the counterparty a termination or consent right triggered by the deal (Tier 3).
- `auto-assign`: no restriction, or explicit permission to assign to affiliates or successors (Tier 4).
- `silent`: no assignment clause (Tier 2).
- `not_reviewed`: the clause could not be read or located, so the contract is flagged for manual review.